A research lab reaches Claude through Google Cloud (Anthropic managed), and its systems administrator, Hye-jin, has been asked what traffic limits the lab's organization has. She signs in with gcloud and would like to check from the same shell.

In this setup, the List Organization Rate Limits call, which lists the organization's Messages API rate limits, goes to `claude.googleapis.com` and carries a gcloud access token as its bearer token:

```bash
curl https://claude.googleapis.com/v1/projects/$ANTHROPIC_GOOGLE_CLOUD_PROJECT/locations/global/claudeOrganization/invoke/v1/organizations/rate_limits \
    -H 'anthropic-version: 2026-10-21' \
    -H "Authorization: Bearer $(gcloud auth application-default print-access-token)"
```

Hye-jin sets `ANTHROPIC_GOOGLE_CLOUD_PROJECT` to her project, which fills in the URL. The path continues with `locations/global/claudeOrganization/invoke` and ends in the endpoint's own path, `/v1/organizations/rate_limits`. The shell runs `gcloud auth application-default print-access-token` inline and places its output in the `Authorization` header.